# Rollout memo: moving Claude for Government Web users to Claude Desktop

**To:** Help desk and organization owners
**About:** What members will see in Claude Desktop

**The import invitation.** Our organization is linked to Claude for Government Web, so we can use **Show the Claude for Government Web import banner** under Config > Appearance. Release 2026.09.24.2 added it. Members on Claude Desktop 2.9939.2 or later see a banner that invites them to bring over their chats and projects. Skipping it is not always final: release 2026.09.30.1 let the banner reappear a few days later on Claude Desktop 2.16120.0 or later, until the member runs the import or has skipped it a few times. A returning banner is expected behavior.

**A possible relaunch prompt.** We have **Chat in Claude Desktop** on, **Cowork in Claude Desktop** off, and nothing chosen for **Claude Desktop home**. Release 2026.10.21.1 announced that members in this configuration may be asked to relaunch starting November 9, 2026 (UTC). The new home screen follows the relaunch. It does not give them Cowork.

**File access in Code sessions.** We are turning on **Block reads outside workspace folders**, found under Sessions and access since release 2026.09.25.1. In a Claude Desktop Code session, Claude's file tools will be unable to read anything beyond the project folder and the Allowed workspace folders. When a member reports that Claude can't read a file, check first whether the file sits outside those locations.